`stop_reason` needs a new branch in code that migrates from Claude Opus 4.1 to Claude Opus 5.6. The newer model accepts a request as long as the input fits the context window, and a response that fills the window ends with `model_context_window_exceeded`. Claude Opus 4.1 instead returns a 400 error when input plus `max_tokens` exceeds the window, unless the `model-context-window-exceeded-2025-08-26` beta header is sent. In Python:

```python
response = client.messages.create(...)

if response.stop_reason == "model_context_window_exceeded":
    # Handle context window limit appropriately
    pass
```